**Arguments of `WorkloadIdentityCredentials` in the Python SDK**

`WorkloadIdentityCredentials`, imported from `anthropic`, is passed to `anthropic.Anthropic(credentials=...)` so that the Python client authenticates through Workload Identity Federation. In an Azure Kubernetes Service (AKS) pod, `identity_token_provider` receives the function itself that returns the Microsoft Entra token, written without call parentheses. The other four arguments identify the federation rule, organization, service account and workspace. Here `fetch_entra_token_via_federation` is the pod's function that returns the Entra token as a string.

```python
import os

import anthropic
from anthropic import WorkloadIdentityCredentials

client = anthropic.Anthropic(
    credentials=WorkloadIdentityCredentials(
        identity_token_provider=fetch_entra_token_via_federation,
        federation_rule_id=os.environ["ANTHROPIC_FEDERATION_RULE_ID"],
        organization_id=os.environ["ANTHROPIC_ORGANIZATION_ID"],
        service_account_id=os.environ["ANTHROPIC_SERVICE_ACCOUNT_ID"],
        workspace_id=os.environ.get("ANTHROPIC_WORKSPACE_ID"),
    ),
)
```